google-ads-weekly-optimization is a skill included in HireOtto Marketing Skills, the Claude marketplace plugin made by HireOtto. It reviews mature Google Ads performance, search terms, keyword and ad opportunities, and Search visibility. Its review also covers prioritized optimization candidates. The plugin has a separate skill, google-ads-daily-ops, for daily or short-period operational checks.